**Switching from a short blocklist to a short permit list**

Nadia, who administers Claude for an engineering consultancy, learns that a co-administrator moved the organization from blocking a few programs to permitting only a few. She worries that the list she built earlier is gone.

It is still there. For computer use, where Claude sees the screen and uses the mouse and keyboard, an organization chooses which app list applies, and changing that choice keeps both lists. The Compliance API activity feed (`GET /v1/compliance/activities`) records the switch as `claude_computer_use_app_list_mode` (`ClaudeComputerUseAppListMode`) in a `ClaudeOrganizationSettingsUpdated` activity's `updates` array:

```json
{
  "type": "claude_computer_use_app_list_mode",
  "current_value": "allowed_apps",
  "previous_value": "denied_apps"
}
```

The possible values are `"allowed_apps"`, `"denied_apps"` and `"unspecified"`. `current_value`, the saved choice after the change, is always set. A null `previous_value` means no choice had been saved or it could not be read.